A stream from Claude Sonnet 5.6 that uses strict tool use or structured outputs can end with an `error` event and leave a tool call half written. Drop that call entirely, neither executing it nor including it in the next request. Quiet periods are also expected, because larger pieces of output arrive as much as 30 seconds apart, so lengthen any short idle timeout. The sign of an unfinished call is a missing `content_block_stop` event.